**How to hold a smooth spoken conversation in Claude voice mode**

Claude voice mode offers two ways of listening. Hands-free mode, the default, listens continuously and replies at natural pauses. Push-to-talk mode listens while you hold a button. These steps apply on Claude Mobile, Claude Desktop and the web.

1. **Pick your spot.** Begin somewhere quiet, since hands-free mode performs best when yours is the only voice Claude can detect. In a crowded or loud place, switch to push-to-talk.
2. **Check the microphone.** Claude needs microphone permission on your device. If your speech is being misheard, verify that permission, reduce the surrounding noise or move to push-to-talk, and speak clearly at an ordinary speed.
3. **Talk the way you normally do.** Slowing down or inserting artificial pauses is unnecessary, because voice mode is designed to follow natural speech patterns.
4. **Split long questions.** A question with several parts can go better when you ask each part separately instead of all at once.
5. **Cut in when the answer drifts.** Start talking and Claude stops to listen. No button press is needed for this in hands-free mode.
6. **Deal with unwanted interruptions.** When Claude repeatedly answers before you have finished, leave shorter gaps between thoughts or move to push-to-talk for tighter control over when it listens. Relocating to a calmer environment is also worth trying, because ambient noise sometimes causes false interruptions.